# Which curl command fetches file metadata on your platform?

Get File Metadata in the Claude API's Files API is called differently depending on where you reach Claude. All four commands below end in `/v1/files/$FILE_ID` and send `anthropic-version: 2026-10-21`. The host and the credentials are what change.

**If you call the Claude API directly**, send your Anthropic API key as a bearer token:

```bash
curl https://api.anthropic.com/v1/files/$FILE_ID \
    -H 'anthropic-version: 2026-10-21' \
    -H "Authorization: Bearer $ANTHROPIC_API_KEY"
```

**If you use Claude Platform on AWS**, curl signs the request with AWS SigV4 for the service `aws-external-anthropic`. The region appears in both the host and the signing string, and the workspace ID goes in a header:

```bash
curl https://aws-external-anthropic.$AWS_REGION.api.aws/v1/files/$FILE_ID \
    -H 'anthropic-version: 2026-10-21' \
    --aws-sigv4 "aws:amz:$AWS_REGION:aws-external-anthropic" \
    --user "$AWS_ACCESS_KEY_ID:$AWS_SECRET_ACCESS_KEY" \
    -H "x-amz-security-token: $AWS_SESSION_TOKEN" \
    -H "anthropic-workspace-id: $ANTHROPIC_AWS_WORKSPACE_ID"
```

**If you use Google Cloud (Anthropic managed)**, the URL names the project and the workspace, and the bearer token is an access token printed by gcloud:

```bash
curl https://claude.googleapis.com/v1/projects/$ANTHROPIC_GOOGLE_CLOUD_PROJECT/locations/global/workspaces/$ANTHROPIC_GOOGLE_CLOUD_WORKSPACE_ID/invoke/v1/files/$FILE_ID \
    -H 'anthropic-version: 2026-10-21' \
    -H "Authorization: Bearer $(gcloud auth application-default print-access-token)"
```

**If you use Microsoft Foundry**, the host starts with your Foundry resource, and the key goes in an `api-key` header rather than in `Authorization`:

```bash
curl https://$ANTHROPIC_FOUNDRY_RESOURCE.services.ai.azure.com/anthropic/v1/files/$FILE_ID \
    -H 'anthropic-version: 2026-10-21' \
    -H "api-key: $ANTHROPIC_FOUNDRY_API_KEY"
```

Two questions separate the commands quickly. The first is how the request authenticates: a bearer token for the Claude API and Google Cloud, a SigV4 signature for AWS, and `api-key` for Foundry. The second is where the workspace appears: in a header on AWS, in the URL on Google Cloud, and nowhere in the Claude API and Foundry commands.